**Q: I want Claude to reach a bunch of outside services and data sources, and I'm tired just thinking about writing a tool definition for each one and running them all myself. Is there a way around that?**

Look at the Model Context Protocol, usually shortened to MCP. MCP is an open standard that connects Claude to outside services and data without you having to define and run every tool yourself, which is exactly the burden you describe.

To learn it hands-on, Claude Academy offers a course called Introduction to Model Context Protocol. In that course you build MCP servers and MCP clients using the Python SDK.